Right after installing the Learning Output Style plugin for Claude Code, a data analyst goes looking for the command that switches it on. She expects to type something special each time she wants to be asked for code. There is nothing to type. Once installed, the plugin activates automatically at session start, and it needs no slash commands or special invocations. A slash command is an instruction typed with a leading slash, and this plugin's learning mode doesn't depend on one. What she does is open a Claude Code session and work on her coding tasks as she usually would. Claude then pauses at strategic points to request her input. The plugin's listing sums up the procedure as "just start coding and learn by doing."